Strong, Possible and Poor are the three fit ratings a champion can receive after moving to another company. Two things set the rating: the seniority of the new title, and the company context, which is what the user's company sells and who it sells to (its ICP). Each rating comes with the fields that decided it. This scale is used by the watchlist skill in the partner-built Common Room plugin for Claude.